**Default values for `keep_n` and `interval`**

In Anthropic's cache-aware rolling buffer for Claude computer use, `keep_n` is the number of recent screenshots held at full resolution and `interval` is the number replaced with placeholders per prune. Anthropic's May 13, 2026 article suggests starting with `keep_n = 3` and `interval = 25`, both tunable. Raising `interval` produces fewer prune events and better cache efficiency, at the cost of a larger tail of full-resolution screenshots and more tokens. Anthropic advises measuring cache hit rate and total input tokens on a representative trajectory, then adjusting.